The office manager at an architecture studio keeps a leaderboard of Claude use and wants people's names on it. Her developer, Sana, needs to know where each usage row says whose tokens it counts.

The leaderboard draws on the Claude API's Get Per-User Token Usage endpoint, `GET /v1/organizations/analytics/user_usage_report`, a legacy report for Claude Enterprise plans that needs a `read:analytics` key. Every row in the response's `data` array identifies its user in an `actor` object, which is always a `user_actor`. An example:

```json
"actor": {
  "deleted": true,
  "email_address": "jane@example.com",
  "name": "Jane Smith",
  "type": "user_actor",
  "user_id": "user_01AbCdEfGhIjKlMnOpQrSt"
}
```

Sana can display `name` and `email_address`, key records on `user_id`, and read the boolean `deleted`. Only usage attributed to a user account appears in this report. New integrations should use `GET /v1/organizations/analytics/usage` in the Usage and Cost Analytics API.